A Canva job can report success even though the design did not render correctly, and `design.canva.ai` URLs expire. Two rules follow from those problems. Claude produces a permanent PNG export of each design ahead of showing it, and Claude keeps `design.canva.ai` links from being embedded in any message. Both are approval gates of canva-creator, the campaign-execution skill in Anthropic's small-business plugin.